**How do I get Fable working as my advisor when Claude Code says I need to consent to usage credits?**

On some plans, Fable usage bills to usage credits, and Fable acting as the advisor (the second model Claude consults, a deprecated Claude Code feature) bills the same way. If your account requires that consent, accept it first:

```
/model fable
```

Choose to continue on Fable, and Claude Code records the consent. Then set the advisor:

```
/advisor fable
```

Watch for a side effect: accepting also saves Fable as your selected model. If you wanted something like a Sonnet main model with a Fable advisor, switch the main model back with `/model`.